User OAuth and Device Flow are the two Zoom OAuth flows that issue a refresh token, according to the Zoom plugin's OAuth flows guide in Anthropic's knowledge-work-plugins repository. The guide gives the lifetime of that refresh token as commonly about 90 days. Server-to-Server (S2S) OAuth and the Chatbot flow issue no refresh token, so apps using them request a new token when the access token expires.